Every month an operations analyst at a retailer has figures scattered between an exported spreadsheet, a written report and the company's customer database, and he has to turn them into something leadership can read at a glance.

Claude Artifacts is meant for this kind of presentation of numbers. According to Anthropic, the work can start from a spreadsheet, a report, or a live connection to a CRM (customer relationship management system) such as Salesforce, or to data platforms. What comes back is a dashboard or a deck that tells the story in the data.

The analyst can begin from whichever input he has and ask Claude in conversation for the format he needs. Claude Slides is on every plan, while Claude Dashboards is in beta on paid plans.